A university systems administrator, Marek, changed the Kubernetes Deployment of Claude Code's self-hosted Agent Proxy and started waiting for it:

```bash
kubectl --context '<context>' -n agent-proxy rollout status deployment/agent-proxy
```

The command keeps waiting with no success message, and `kubectl get pods` shows one pod in `CrashLoopBackOff`. He is tempted to apply the manifest again and see whether anything changes.

The place to look is that pod's log. When an Agent Proxy rollout keeps waiting, or a pod shows `CrashLoopBackOff`, read the log of the affected pod for the reason. A refused key is one example of what it can report. Marek holds off on checking the proxy until the rollout has finished and no pod is `Terminating`, since old pods can serve requests with their old settings until then.